**Q: Our iOS app has free and paid tiers. Can Anthropic tell from the App Attest token which subscriber is calling, so it can treat them differently?**

The token holds no end-user identity, so it can't tell subscribers apart. App Attest identifies your app, meaning a genuine build of what you registered, and not the person using it. Any per-user logic, including what free and paid subscribers are each allowed to do, has to be handled in your app.

The token is narrow in other ways too. It is scoped to your workspace, and on the Claude API it can do two things only: send messages and count tokens.